Imagine a Claude API request whose tool list includes one that creates support tickets. Sending that request as part of a prompt-caching test may cause the tool to execute, and real tickets could appear if the test targets the live system. Such a test belongs in a scratch environment, and the same holds for any request whose tools change state. The test in question is the cache probe, a scratch script that sends the same request twice to see whether the second one reads from the cache.